The Entra admin center (entra.microsoft.com) is where an admin registers a customer-owned app for the Claude Office add-in: App registrations → New registration, created as single-tenant. The claude-for-msft-365-install plugin describes the simplest topology as a single app that plays two roles. It is the client, because the add-in signs in as it, and it is the resource, because the customer's backend validates tokens audienced to it. Organizations whose policy requires it can split these roles into two apps.